Chat deletion in the unified Claude experience (Chat and Cowork unified on Team plans) also deletes the cloud sessions Claude started in that chat, including their transcripts. Some things aren't deleted with a chat: Cowork cloud sessions a member starts directly, scheduled tasks and their runs, and Cowork history on a member's computer. One case needs care. If a member continued a Cowork task in a chat, deleting that chat can also delete the task.